The operations lead at a design shop on a Claude Team plan heard from a friend at a larger company that Google can push its staff directory straight into Claude. He wants the same thing so that new hires don't need manual setup.

What his friend described is SCIM auto-provisioning, the directory sync from Google Workspace to Claude. It is available only on Enterprise plans and eligible Console organizations, so a Team plan can't use it. While configuring Google Workspace single sign-on for Claude, a Team plan admin skips the auto-provisioning step in the Claude SAML app entirely and goes on to assigning the app to users. For provisioning, Team plans can use JIT provisioning instead. The remaining Google Workspace sign-on steps, such as creating the custom SAML app and mapping Primary email to email, apply to his plan as usual.